A marketer who wants a structured view of how rival companies position themselves, what they say, what content they publish and how present they are in the market can get one from Anthropic's Marketing plugin. The resulting comparison also identifies content gaps, opportunities and threats. The skill that does this research and writes the analysis is called competitive-brief, and it is published in the knowledge-work-plugins repository on GitHub.